The Claude API memory tool, declared with type `memory_20250818`, gives Claude a directory of files that persist between sessions. What goes into those files can be steered by the developer's prompt. One example instruction limits memory to a single subject, with `<topic>` replaced by the subject you care about:

```text
Only write down information relevant to <topic> in your memory system.
```

The `tools` entry `{"type": "memory_20250818", "name": "memory"}` is the tool's entire configuration, and this kind of guidance is written in the prompt.